**Q: Our organization's Claude Code plugin registers a tool. Am I right that with sec-default on, an employee's plugin can't hide it or rewrite its listing, whatever we call it?**

Yes, provided the tool's entry says who registered it. At `tool.list` and `tool.offer`, the built-in sec-default mod checks the entry's `registeredBy`. If that names a plugin in the organization's `prepend` or `append` tier, or a plugin whose id managed `enabledPlugins` turns on, the tool is listed as the organization's tiers listed it, whatever its name. A plugin that a person installed cannot remove it or reword it. For a registered tool listed by its name alone, sec-default reads whether it is the organization's off the name pattern `mcp__<plugin>__<tool>`.